"Is there a monthly cap on this?" the finance manager of a car-rental software vendor asks, the day before Claude goes live in the company's newly linked Slack workspace. The developer assumes some default ceiling exists.

Claude Tag, which puts Claude's Slack behavior under the organization's control, has no monthly spend limit of its own until someone saves one in claude.ai. So the Claude Tag spend limit needs checking before Claude is turned on in a newly connected workspace.

The order matters when the rollout uses Anthropic's Terraform provider. Applying `settings = { enabled = true }` on an `anthropic_beta_claude_tag_slack_workspace` resource turns Claude on in every channel that doesn't set its own value. The developer should confirm the limit in claude.ai, have one saved if the company wants a cap, and only then run `terraform apply`. The Claude Tag API is in beta and restricted to Claude Enterprise organizations.